Claude for Intune is a managed Claude app that Anthropic announced as available in the Claude changelog on October 5, 2026. It is meant for organizations that manage iPhones and iPads with Microsoft Intune. Such an organization can give its employees the app on devices that the company owns and also on the employees' personal devices. The changelog entry carried the title "Claude for Intune is now available."